The request-building code and the agent loop of a Claude API application are the only source of structural latency facts, which no log shows. Reading them costs nothing in API spend and answers four questions: what each call sends and whether it is cached, how many calls a task makes and what happens between them, what the model writes (thinking included), and what the user sees in the meantime.